**Deleted working directory in `claude -p` and Agent SDK sessions**

A Claude Code session started with `claude -p` (non-interactive mode) or through the Agent SDK keeps running if its working directory is deleted partway through. Two things change while the directory is gone. When a new turn starts without it, Claude Code emits a warning message in `stream-json` output, the newline-delimited JSON format selected with `--output-format stream-json`. Shell commands also fail, and they go on failing until the directory exists again.